One call out of many is refused in an operations script for a hotel concierge chatbot. The calls that upload files and submit batches succeed. The refused one concerns the company's whole Claude setup, not a single workspace. The script's identity holds `roles/claude.user`.

Claude Models on Google Cloud (Anthropic managed) separates two levels. Workspace resources, such as files and batches, belong to one workspace, and Claude User can create and change them. Organization-level routes act on the Anthropic organization as a whole. The permissions checked on the organization are exactly what `roles/claude.admin` (Claude Admin) adds to everything `roles/claude.user` allows.

The script's identity therefore needs the admin IAM role, granted on the Google Cloud project:

```bash
gcloud projects add-iam-policy-binding my-project-id \
  --member="serviceAccount:my-app@my-project-id.iam.gserviceaccount.com" \
  --role="roles/claude.admin"
```

The guest-facing chatbot, which only sends messages, can stay on `roles/claude.user`.